The Discussion meeting of the MCP Progressive Disclosure Working Group takes place weekly. Its purpose is threefold: aligning on requirements, reviewing approaches, and going over experimental findings related to organizing Model Context Protocol primitives (tools, resources, prompts and tasks) beyond flat lists. The length of the meeting has not been fixed and is still to be determined.